An app may discard the partial text of a stopped Claude response and still pay for it. The bill includes the request's input tokens plus whatever output had streamed so far. This applies when a safety classifier halts the response partway through the stream, an event that Claude Platform calls a streaming refusal.